**Q: How do I switch off Claude Code's telemetry when `ANTHROPIC_BASE_URL` points at a proxy? Claude Enterprise org with CMEK.**

Set the `DISABLE_TELEMETRY` environment variable to `1`:

```bash
export DISABLE_TELEMETRY=1
```

A custom `ANTHROPIC_BASE_URL` means that Claude Code connects through an LLM gateway or proxy. In that setup, customer-managed encryption keys (CMEK) on Claude Enterprise do not apply to Claude Code's operational telemetry, so it's encrypted with Anthropic's key instead of yours. The variable turns that telemetry off; it doesn't bring the telemetry under your key.